Tap-mode voice dictation in Claude Code 2.1.332 stops when the user sends the prompt. It also stops, and says why, in several other cases: the user edits the prompt, a panel covers the prompt, the connection is lost, or a separate recorder program is lost. These stopping conditions were a change introduced in that release.